**Decision guide: scArches mapping, surgery or retraining**

scArches (single-cell architecture surgery) supports transfer learning without full retraining. It can map new data to an existing reference atlas, extend a model with new batches or studies, and integrate a new dataset, called the query, while preserving the reference structure. The questions below rest on the recommendations in `scarches_mapping.md`, from the scvi-tools skill of the bio-research plugin in Anthropic's knowledge-work-plugins repository.

**Is a pre-trained model available?** If there is none, the guide says to train scANVI from scratch. If there is one, it must have been trained with scvi-tools for the mapping workflow to load it.

**Does the query resemble the reference?** For a query that is very different from the reference, the guide says to consider retraining.

**What is the goal?** To place a query on an existing atlas, use scArches query mapping. To extend the atlas with new data, use scArches model surgery.

**Are cell type labels needed?** The answer decides which model class to load:

```python
reference_model = scvi.model.SCVI.load("reference_model/")

# Or load scANVI for label transfer
reference_model = scvi.model.SCANVI.load("reference_scanvi_model/")
```

Transferring labels from reference to query requires a scANVI reference that was trained with labels. With such a model loaded as `reference_scanvi`, the guide prepares the query, builds a query model and fine-tunes it for at most 100 epochs with no weight decay:

```python
scvi.model.SCANVI.prepare_query_anndata(adata_query, reference_scanvi)
query_scanvi = scvi.model.SCANVI.load_query_data(adata_query, reference_scanvi)
query_scanvi.train(max_epochs=100, plan_kwargs={"weight_decay": 0.0})
```